Running a Middesk business verification from start to finish takes four steps: determining which checks the decision requires, creating or finding the business, placing the orders in the correct sequence, and reporting the result. The Middesk plugin in the Claude plugin marketplace gathers all four into a single component, which is named `verify` and sits alongside the plugin's `lookup` component.